**Our build tool takes several minutes and the chat just hangs. Is there a way to say "I'll get back to you" to Claude?**
*We run our own tool loop on the Messages API, and users think the app has crashed.*

Yes, async tools on the Claude Messages API are made for this. Your application answers the slow call immediately, so Claude isn't stuck behind it and keeps working. You send the tool's real result later, once the build is done. Without async tools, a long-running tool such as a build or a test run leaves Claude unable to reply to the user or do other work until the tool finishes. The feature is stable and works on select models, including Claude Opus 5.5 and Claude Sonnet 5.5.